**After `claude rm` reports `files that weren't checked against a repository`, can I just finish the job from Claude Code's agent view?**

It depends on your worktree hooks. Copy out the files you want first, then pick your case:

* **No `WorktreeCreate` hook manages the directory:** pressing `Ctrl+X` twice on the session's row in agent view discards the files.
* **A `WorktreeCreate` hook manages it and you have a `WorktreeRemove` hook:** `Ctrl+X` twice tries removing the directory with your hook.
* **A `WorktreeCreate` hook manages it and you have no `WorktreeRemove` hook:** remove the directory yourself, then run `claude rm <id>` again. This is the only route.

The manual route applies in the first two cases as well. Agent view, opened with `claude agents`, is in research preview.